Traffic moves first, and the mark comes off afterward. A platform on Claude Platform follows that sequence when it stops providing safeguards to one of its customers: it redirects the customer's requests, then takes the eligibility mark off the customer's user profile. The mark also disappears if the user profile is deleted. The second part is skipped for a customer whom the platform will serve with zero data retention (ZDR). This is the procedure for ending Enterprise Frontier Safeguards (EFS) for a customer.